**Why an instruction stops applying after a summary**

Suppose an application tells Claude partway through a conversation to answer in bullet points, and later swaps the history for a summary. The bullet-point instruction is no longer in force after the swap. With on-demand compaction (the `compaction` parameter on the Claude Messages API, in beta under `compact-2026-09-04`), messages inside the summarized range are replaced by one `compaction` block. That range includes any mid-conversation `role: "system"` message, which is summarized like the others and loses its effect as an instruction.